An introductory line should open any `role: "system"` message placed after tool results when the model is Claude Opus 5.6 on the Claude Messages API. The wording depends on where the text came from:

- From the application: "This app received the following while you were working."
- From the user: "The user sent the following message while you were working."

Claude Opus 5.6 might ignore text such as a decision or a handoff note that arrives without this lead-in.